An agency that builds chatbots for restaurants wants to log the organization and workspace headers that come back with each Claude API response. One developer is about to replace the SDK with hand-written HTTP calls just to see those headers.

The SDKs can read them already. A raw-response accessor gives access to response headers such as `anthropic-organization-id` and `anthropic-workspace-id`. Its name depends on the language:

| SDK | Raw-response accessor |
| --- | --- |
| Python | `with_raw_response` |
| TypeScript | `.withResponse()` |
| Java | `.withRawResponse()` |
| C# | `WithRawResponse` |
| Go | `option.WithResponseInto()` |
| PHP | `->raw` |
| Rust | `.with_response()` |

Ruby is the exception. In the Ruby SDK, response headers are read through middleware, the same route that exposes the request ID. The developer can keep the SDK, make the call through the accessor for the project's language, and log the two header values.